# Deciding whether your storage can handle Claude file transfers

A Claude connector that uses the experimental `io.modelcontextprotocol/files` MCP extension moves file bytes through targets, which are addresses on your storage that receive an upload or serve a download. Put these questions to a candidate storage service.

**Is it fast enough to receive?** It must take the file and respond within 80 seconds, or within 30 seconds plus 1 second for each 4 MiB when that is longer. The response has to come no more than 60 seconds after the last byte, and that wait is part of the total. Reading can't pause for longer than 30 seconds. An upload fails on any miss.

**Is it fast enough to serve?** The response to a `GET` has to begin in 30 seconds. The body gets 30 seconds plus 1 second for each 256 KiB, and must deliver 1.875 MiB or more in any 30 seconds. No `GET` may last beyond 290 seconds. A download fails on any miss.

**Do its URLs and headers fit?** The URL limit is 8,192 bytes. A target allows 16 headers, with 128 bytes for a name and 4,096 bytes for a value. Claude refuses an upload request with an oversized target, and omits the file from a download.

**Does it need a form for uploads?** A form can have 32 fields and 65,536 bytes overall, with names up to 128 bytes and values up to 8,192 bytes. Claude refuses an upload request whose form is larger.

**How much state must the server carry between the two calls of an upload?** The `requestState` value in the upload request should be under 32,000 ASCII characters, or Claude can refuse the request.